**Q: Procurement is weighing AWS, Google Cloud and Microsoft for our Claude deployment. Does picking one of them put custom tool definitions into some preview tier?**

No. Defining tools for Claude, which covers writing tool schemas, describing each tool and controlling when Claude calls it, has stable status on each of these platforms:

- Claude API
- Amazon Bedrock
- Amazon Bedrock (bedrock-runtime)
- Claude Platform on AWS
- Claude Models on Google Cloud (Anthropic managed)
- Claude Models on Google Cloud (Google managed)
- Microsoft Foundry

That covers AWS, Google Cloud and Microsoft alike. On Google Cloud, the Anthropic managed and the Google managed offerings are both stable, so that choice leaves the feature's status unchanged.